**I count deleted artifacts by counting deletion events, and I've been attributing each one to the artifact's author. My totals look too high. Why?**

Both assumptions are off. The `claude_published_artifact_deleted` activity (`ClaudePublishedArtifactDeleted` object) from the Compliance API's `GET /v1/compliance/activities` records that a published artifact was deleted or unpublished. That can be done by its creator, by an organization admin, through the Compliance API, or by Anthropic, for example when the artifact was removed for a policy violation. A single artifact can also have more than one of these activities, such as when its deletion is retried. To count artifacts, count distinct values of `claude_published_artifact_id`, the published artifact's identifier, instead of counting events.